**Briefing: which answers trigger discernment-nudge**

The discernment-nudge skill in Anthropic's anthropics/skills repository has Claude append a few specific follow-up questions, called a nudge, to answers a user should examine before acting. Its premise is that people tend to trust confident, well-organized AI answers at face value. The skill regards that as usually harmless, but says that when money, health, a cited claim or a plan is at stake, a short pause can catch a wrong assumption or absent context. It lists six clear triggers.

1. **Numbers.** Estimates, projections, costs, timelines, rates or probabilities that are plausible but not grounded in the user's specific situation.
2. **Consequential advice.** Recommendations on business strategy, health, legal, financial, career or interpersonal matters, where the right answer depends heavily on context Claude does not have.
3. **Facts likely to travel.** Factual or historical claims the user seems likely to act on or repeat in a decision, a report or somewhere else that matters. Claims read only to understand a topic do not count. Questions people typically ask when weighing a diet, supplement or treatment for themselves are treated as actable even when the user does not say so.
4. **Chained reasoning.** Multi-step analysis in which an early assumption, if wrong, would change the conclusion.
5. **Interpretation.** Data or research that Claude has read on the user's behalf.
6. **Drafted artifacts.** Goals, a plan, a pitch, a proposal or an email whose content depends on choices or assumptions about the user's situation.

The sixth trigger has a limit. When the user supplied the substance and Claude merely reshaped or reformatted it, the draft falls under the skill's rule for user-provided material, and no nudge is added.